**Q: What does the close-month skill give me at the very end of a run? I'd like to know what summary to expect.**

The close-month skill, part of Anthropic's Small Business plugin in the anthropics/knowledge-work-plugins repository, instructs Claude to finish with a recap that is one paragraph long. That paragraph covers four things: the month's revenue and margin, any gaps that are still open, the midpoint of the 30-day cash forecast along with the top risk to it, and the paths to the files that were saved. The recap comes after the skill's three steps, in which the books are reconciled, the forecast is refreshed from the closed numbers, and the close packet is published.